**Q: I'd like to show a UI resource from an MCP server inside my TypeScript Agent SDK app. What does the SDK give me, and can I just drop it into my page?**

Use `readMcpResource()`. It returns an `SDKControlMcpReadResourceResponse`, which carries the server's `resources/read` result:

```typescript
type SDKControlMcpReadResourceResponse = {
  contents: {
    uri: string;
    mimeType?: string;
    text?: string;
    blob?: string;
    _meta?: Record<string, unknown>;
  }[];
};
```

Don't insert it straight into your page. The contents are untrusted third-party HTML, so render them in a sandbox.

Two conditions apply before you call it. You need TypeScript Agent SDK v0.3.280 or later, and the method is available when the `capabilities` on the init message include `mcp_read_resource_v1`. It accepts only `ui://` URIs.